A parallelization workflow can execute faster than the sequential alternative. In this pattern, an application splits a complex task into specialized sub-tasks for Claude, runs them simultaneously and aggregates the results in a final step. Because the sub-tasks run in parallel, the total time is often less than with a sequential approach. The gain is common but not guaranteed in every case.